To change the sharing settings of a deck you requested on your phone, switch to Claude on the web or Claude Desktop, because the mobile apps do not change them. Claude for iOS and Claude for Android do let you request a deck, design, or doc, then view and edit the result. The web and Desktop apps handle creating, editing, sharing, and starting from templates. In Claude Code, session output can be published, and designs and docs can be made. Across all these apps, the item Claude produces is called an artifact.